The executive who can approve new agreements at a ferry operator is away until next month. An admin has already answered how each Claude organization is used, picked a new one for a timetable-writing tool, and now faces an agreement that he can't accept today.

On Claude Platform, he can leave without losing those answers. At the Enterprise Frontier Safeguards (EFS) terms in the Verification Portal, Anthropic's site for applying to programs, he clicks **Finish without terms**, or **Cancel** if that button isn't there. Either button keeps the use marked for each organization, and the terms can be accepted later. Neither one creates a new organization, so the one for the timetable tool won't exist yet; the portal usually creates it as the terms are accepted. EFS, which is in beta, stays off until the company accepts the terms and sets up a workspace.